Five lookups stand between a question and an answer in a solar installer's quoting tool: roof measurements, local sunlight data, panel stock, installer availability and pricing. Built on the Claude API, the tool currently handles them as five roundtrips. Claude sends a `tool_use` block requesting a function, the app returns a `tool_result` block with the output, and the cycle repeats. All five raw outputs then sit in the conversation history, although the customer needs only the quote.

With programmatic tool calling on Claude Platform, the flow changes. Claude emits a single script, and that script calls all five functions from within Anthropic's code execution sandbox. The sunlight tables and stock lists are intermediate results, and they never enter the conversation history, so they take no room there on later turns.